**Shortening the timeout to 3 seconds**

*House rule: no outbound call waits longer than 3 seconds. Harmless to apply that to the Linked billing refresher?*

Not as a standalone change. The Python refresh sample for Linked billing (Claude Platform OAuth, in beta) has three linked request timings: 2 seconds to connect, 10 seconds for an answer, and a 4-second window in which a second request may go out.

```python
REQUEST_TIMEOUT = httpx2.Timeout(10, connect=2)
SECOND_REQUEST_DEADLINE_SECONDS = 4  # keep this under the 10-second read timeout
```

Because 4 is below 10, a request that hit the read timeout has already missed the window and is never sent again. That matters, since a timed-out refresh might still be running. With a 3-second read timeout and a 4-second window, the code would resend it. The second-request deadline must stay under the read timeout.